**Loading a transparency log key into a DER parser**

Code that wants a plain DER `SubjectPublicKeyInfo` for the beta Access Transparency transparency log of the Compliance API can base64-decode the `public_key` field of a `log_keys` entry and use the result. Starting from the C2SP note-verifier form takes an extra step. In `<origin>+<key_hash>+<base64 key>`, the decoded key begins with a type identifier ahead of the DER bytes: `0xff` plus `axt.anthropic.com/ml-dsa-65` on an `ml_dsa_65` key, or the single byte `0x02` on an `ecdsa_p256_sha256` key. That prefixed form is the `verifier_key` field.